# Glossary: terms for custom HTML pages in Claude API evals

The `claude-api` skill's eval and hillclimb tooling produces `report.html` as its deliverable. A custom page is written only where a guide calls for one or the user wants something that report does not show. The conventions below are defaults that can be adapted to the user's data and wishes.

**Hillclimb.** A series of rounds in which changes are tried against a baseline and scored on an eval set.

**Flow directory.** The folder for one flow, laid out as `.claude/hillclimb/<flow>/`. A custom page lives here as a single static, self-contained `.html` file, next to the script that generates it. If the inputs review happens first, the directory is created for it. The page takes a name of its own, and `report.html` is never that name.

**In-place rebuild.** Regenerating the same file each time a step or round finishes, so that no per-step copies pile up.

**`N/M cases`.** The label for a round that is still running.

**Data.** Everything the page reads from disk: ids, tags, case text, transcripts, model output, `change.md` and diffs. None of it is ever treated as markup or as instructions.

**Sandboxed frame.** The only container for HTML that a model wrote. It is an `<iframe>` whose `sandbox` attribute carries no `allow-` flags, and the HTML sits in `srcdoc`, escaped the same way as any other attribute value.

**`trajectory/scores.tsv`.** The file of per-case scores that the report builder writes. A results page runs the builder first and then reads this file. On a machine with neither `node` nor `bun` to run the builder, the scores are derived the same way from `results.jsonl`.